To change whether Claude Code resumes a task after a claude.ai usage limit resets, without editing JSON, run `/config` and look for the row labeled **Continue automatically at usage limit**. Your choice is saved to user settings under the key `autoContinueAtUsageLimit`, a key that needs v2.1.234 or later. If the row is missing on a supported version, check whether your organization's managed settings or the `--settings` flag already provide a value, because Claude Code removes the row from view in either case.